A data engineer at a weather-analytics firm is writing a helper that identifies a Cloud Storage bucket for Claude on Google Cloud's Agent Platform. He has the bucket's name and is unsure what else identifies it.

In the beta Claude API's Google-managed data controls, a `BetaGoogleManagedBucketReference` names a bucket by the project that holds it and by its own name. It has two fields, and both are strings. `bucket_name` is the bucket's Cloud Storage name. `project_number` is the number of the Google Cloud project that holds the bucket, written in decimal.

```json
{
  "bucket_name": "example-bucket",
  "project_number": "123456789012"
}
```

The values above are placeholders. His helper has to look up the project's number and pass it as a string, in quotation marks, even though it is made of digits.